Checking the endpoint type is part of upgrading to Claude Sonnet 5.6 on Google Cloud from Claude Sonnet 4, Claude Sonnet 4.5, Claude Sonnet 4.6 or Claude Haiku 4.5. If requests already go to a global or multi-region endpoint, the type is right for the new model. If they go to a regional one, they have to move, since Claude Models on Google Cloud (Google managed) doesn't offer Claude Sonnet 5.6 on regional endpoints.